`allowed_hosts` helps determine whether the Claude API restrictions affect a cloud sandbox with `limited` networking in Claude Managed Agents (beta). The setting is spelled `allowedHosts` in Java and PHP and `AllowedHosts` in C# and Go. The restrictions apply when it lets sandbox code reach `api.anthropic.com` and that code calls the Claude API. Allowing the host does not ensure acceptance: a request carrying a valid key can still be rejected.